Checking every access request whatever its origin, designing systems in the expectation of compromise, and granting only the minimum access a task needs are three practices with formal names: never trust and always verify, assume breach, and least privilege. Anthropic's guide on Zero Trust for AI agents identifies them as the three defining principles of one framework. That framework is Zero Trust, which sets aside perimeter-based security in favor of the premise "trust nothing, verify everything, assume breach has already occurred."